Lucas stages his changes carefully but then types commit messages like "fix stuff". He wants a one-line shell alias that looks at what he staged and commits it with a sensible message, without granting broad shell access.

Claude Code's non-interactive mode, `claude -p`, can do it with one narrow rule in `--allowedTools`, the flag that lists tools Claude may use without a permission prompt:

```bash
claude -p "Look at my staged changes and create an appropriate commit" \
  --allowedTools "Bash(git commit *)"
```

Lucas might expect to need a second rule so that Claude can inspect the changes. He doesn't: `git diff --staged` is a read-only command, and Claude can run it without a rule. Only `git commit` needs to be allowed. He should keep the space before the `*`, since `Bash(git commit*)` would also match `git commit-tree`.